Creating, fetching, changing and removing a Zoom webinar each call for a different granular OAuth scope. The Zoom plugin for Claude, in the anthropics/knowledge-work-plugins repository, records the pairings in its granular scopes reference, and it lists `:admin` and `:master` versions alongside each base scope below.

```
Create a webinar   webinar:write:webinar
Get a webinar      webinar:read:webinar
Update a webinar   webinar:update:webinar
Delete a webinar   webinar:delete:webinar
```

Creation uses the `write` action, while editing an existing webinar uses `update`.